**Can we keep our own results folder format?**

*We've stored eval output for our Claude app in a homegrown layout for ages. Must we move to the `.claude/hillclimb` structure?*

You can keep yours, on one condition: every case has to carry its full transcript, `usage`, cost, and grade, and all four must come from the same model call.

The `.claude/hillclimb/` layout is the default for someone starting fresh. The first run writes to `.claude/hillclimb/<flow>/baseline/`, where `<flow>` names the flow being evaluated. If you later run a hillclimb loop, it adds numbered sibling directories under the same parent:

```
.claude/hillclimb/<flow>/
  baseline/
  v1/
  v2/
```